A machine learning engineer at a legal technology startup has several AI models to choose from and no consistent way to decide which one is ready for customers. Eve Legal, an AI-native platform for plaintiff-side law firms, offers one example of how to settle the question. According to Anthropic's case study, Eve evaluates model candidates against a proprietary benchmark that it calls PlaintiffBench. The benchmark consists of around 420 test suites, and they are run against every model the company uses. The results act as a gate. Matt Noe, Eve's Co-founder and Chief Product Officer, said, "We are only willing to move forward on a model when we have confidence in those benchmarks." At the time of the case study, Claude Opus 4.8 was Eve's production default for its most complex work.